**Streaming is streaming across the Claude API, right? I expected Managed Agents previews to look like Messages API chunks.**

The two wire formats differ, and the difference is deliberate. Messages API accumulator code does not carry over unchanged to Claude Managed Agents event deltas (beta).

A previewed `agent.message` consists of one `event_start` followed only by `event_delta` events. You won't see start or stop events per content block, nor a stop event for the previewed event. The delta type is `content_delta` instead of `content_block_delta`:

```json
{
  "type": "event_delta",
  "event_id": "sevt_01abc...",
  "delta": {
    "type": "content_delta",
    "index": 0,
    "content": {"type": "text", "text": "Here is the summary"}
  }
}
```

To end a preview, rely on the buffered `agent.message` with the same `id`, and on `span.model_request_end` when that message doesn't arrive.